**Does an update wipe the limits I leave out?**

*If I POST just a requests-per-minute change for a Claude workspace, I figure it replaces the whole set and my token limits vanish. Should I resend everything?*

There's no need. In the Rate Limits API (Admin API), limiter types that your request doesn't name keep their current values. The body for `POST /v1/organizations/workspaces/{workspace_id}/rate_limits/{rate_limit_id}` has a `limits` array of `{type, value}` entries, where `type` is the kind of limit being changed:

```json
{
  "limits": [
    { "type": "requests_per_minute", "value": 2000 }
  ]
}
```

This body changes requests per minute and leaves the group's token limits as they were. The array needs at least one entry, and every entry has to be for a different limiter type.